**Curious about the storage side of `thread` on the Messages API. Since it's all in memory, that makes it ZDR eligible, right?**

No. Message threads (beta, header `message-threads-2026-08-12`) are not ZDR eligible, even though you're right about memory. The API holds a thread in memory, encrypted under a server-managed key, never writes it to durable storage, and deletes it no more than 1 hour after its last use.

The ineligibility is limited to this feature: using message threads does not affect your use of other ZDR eligible features. The 1-hour figure is the deletion limit and differs from how long a thread is usable, since a thread expires 5 minutes after its last request.